Aiko is building a Windows app for a yoga studio's live classes, and she is unsure when to switch on the microphone and camera: in the request to enter the call, or afterward.

The Zoom plugin's join pattern for the Zoom Video SDK on Windows, in Anthropic's knowledge-work-plugins repository, does it afterward. At join time, the session context (the struct passed to `joinSession`) leaves audio unconnected and muted, with local video off:

```cpp
// IMPORTANT: Connect audio in onSessionJoin callback
context.audioOption.connect = false;
context.audioOption.mute = true;
context.videoOption.localVideoOn = false;
```

Both are then started inside `onSessionJoin()`, the callback that reports a successful join:

```cpp
IZoomVideoSDKAudioHelper* audioHelper = g_sdk->getAudioHelper();
if (audioHelper) {
    audioHelper->startAudio();
}
IZoomVideoSDKVideoHelper* videoHelper = g_sdk->getVideoHelper();
if (videoHelper) {
    videoHelper->startVideo();
}
```

`startAudio()` connects audio and `startVideo()` starts video. The example checks each helper pointer for null before using it.